Continuing a Claude API conversation after tool calls takes two history entries in order: Claude's own `response.content` as the assistant turn, followed by one user turn answering all calls together. Failed calls are answered too, with error results. In a Python manual loop, each answer is a `tool_result` block tied to its call by `tool_use_id`; `run_tool` below is the application's function.

```python
tool_results = []
for block in tool_uses:  # after input validation
    tool_results.append({"type": "tool_result", "tool_use_id": block.id,
                         "content": run_tool(block.name, block.input)})
messages.append({"role": "assistant", "content": response.content})
messages.append({"role": "user", "content": tool_results})
```